# Worked example: three device groups, three changes to Code

An IT team runs Claude Desktop on third-party (3P) for three groups. Code, the embedded Claude Code interface, is currently on for all of them. Each change goes where that group's devices get their configuration.

**Engineering, configured from the Enterprise Admin Console.** The team wants no nested sessions, meaning separate sessions that Claude starts for a task. The fix is to put `mcp__ccd_session__start_session` and `mcp__ccd_session__hand_off_to_session` in `disabledBuiltinTools`. Since the console's tool picker omits these names, the administrator takes the current configuration, adds both names, and imports the whole thing as JSON. Starting from the current configuration matters because a console import replaces what was there. The in-app configuration window has the same gap in its picker and also calls for a full JSON import.

**Data team, configured by a bootstrap server.** The goal is the same, but no import is involved. The administrator adds the two names to `disabledBuiltinTools` in the server's response. Had these devices used an MDM profile, the names would go in the profile.

**Sales, configured by an MDM profile.** This group doesn't need Code, so its profile sets `isClaudeCodeForDesktopEnabled` to `false`. Sales staff can no longer open Code, while the Claude tab works as before.

A manager then asks whether the old Code conversations are gone from the sales laptops. They aren't: disabling Code deletes neither sessions nor their conversations. The profile does set `codeSessionRetentionDays`, so the app still removes those sessions after a period without activity.